Only research platform entries keep their links in the body of an advisor's meeting prep doc, where an article title links to its `source_url` and "View the chart" sits next to the point the chart supports. Any other link, returned by a read under `sources:`, appears once and in full next to the name of its system, regardless of the read's status, with no repetition elsewhere and no standalone link list. The pre-meeting skill in Anthropic's Claude for Financial Advisors plugin assigns those links to the Data Note's "Sources and as-of" line.